**Q: I believe my `ai-governance-legal` configuration stays put when the plugin updates, so I won't lose my interview answers. True? And where is it kept?**

True: the configuration survives plugin updates. In the AI Governance Plugin from Anthropic's claude-for-legal repository, the cold-start-interview skill writes your practice profile to this path:

```
~/.claude/plugins/config/claude-for-legal/ai-governance-legal/CLAUDE.md
```

The skill builds the file from two inputs: your answers in the setup interview and your seed documents, such as your AI policy, a prior impact assessment and key vendor AI agreements. You start that interview with `/ai-governance-legal:cold-start-interview`. The resulting practice profile holds the positions and house style that the plugin learned from your team.